**We set `HTTPS_PROXY` on the self-hosted Agent Proxy's machine, so session traffic goes out through our corporate egress proxy, right?**

No. Claude Code's self-hosted Agent Proxy (beta) connects directly and ignores `HTTPS_PROXY` and `NO_PROXY` when it forwards traffic, including Anthropic API calls from runners and sessions. It also connects directly for OAuth 2.0 token requests, and for token requests made with a Google Cloud service account key from a secret reference.

Give the machine a direct route to the Anthropic API and to the hosts that your sessions call. The variables do govern some traffic: GitHub traffic that the proxy relays, and the proxy's own HTTPS calls to the Anthropic API, to AWS, and to Google Cloud for its cloud identity and Secret Manager.